**The `64000` default for models added to a self-hosted Managed Agents catalog**

A model newly added to the catalog of a self-hosted Claude Managed Agents server gets a token cap of `64000` on each call when its entry specifies none. The exception is an ID built from a known model's ID, a hyphen and additional text, which doesn't take this default. An operator can set a different figure, up to but not beyond the output limit of the model. The value is configured in the model's `models.settings` entry through the field `max_tokens`.